**Q: After Update Plugin succeeds, do I only get a status code, or can I confirm the result from the response?**

You get HTTP 200 and the Plugin object. In the Claude Enterprise Plugins API, the response to `POST /v1/organizations/plugins/{plugin_id}` includes fields such as `id`, `name`, `display_name`, `components`, `content_scan`, `latest_version_id`, `served_version_id`, `served_version_pinned`, `marketplace_id` and `owner`. An excerpt:

```json
{
  "id": "plugin_01JyHfbRkZvD1gW7oTqXc3Ne",
  "latest_version_id": "pluginver_01KaZmQpRsTuVwXyZ2b4c6d8",
  "name": "code-review-helper",
  "served_version_id": "pluginver_01K9wPcHd4Rm2Tx8Vq6Ln3Sb",
  "served_version_pinned": true,
  "type": "plugin"
}
```

Look at `served_version_id` for the version being served and at `served_version_pinned` for the pin, which cannot currently be undone.